**I want both message text and thinking previews on one Claude Managed Agents stream. How do I ask for two types?**

Repeat the `event_deltas[]` query parameter, once for `agent.message` and once for `agent.thinking`. Those are the two types that this beta feature can preview:

```text
GET /v1/sessions/{session_id}/events/stream?event_deltas%5B%5D=agent.message&event_deltas%5B%5D=agent.thinking
```

The brackets appear as `%5B%5D` here because a shell treats `[]` as a glob pattern. When you build the request in a shell, either percent-encode them like this or put the URL in quotes. The setting belongs to that one stream connection, so any other connection that should receive previews needs the parameter too. Expect text fragments only for `agent.message`; `agent.thinking` produces just an `event_start` signal.